# Worked Example: Searching a Site with the browser-use-demo Tool

This example follows one sequence of actions that the browser tool in Anthropic's claude-quickstarts `browser-use-demo` makes possible. The task is one of the demo's sample prompts: "Navigate to github.com and search for 'playwright'".

1. **Open the site.** `navigate` requires text, here the URL. The same action takes "back" or "forward" to move through history.
2. **Read the structure.** `read_page` returns the DOM tree with element refs, and `text="interactive"` filters the result. A `ref` is an identifier that the demo's JavaScript utilities generate for a page element. It targets the element reliably across screen sizes, in place of brittle pixel coordinates.
3. **Bring the field into view.** `scroll_to` requires a ref and scrolls that element into view.
4. **Enter the query.** `form_input` sets a form element's value directly and requires both ref and value. An alternative is the keyboard action `type`, which requires text and types it at the cursor.
5. **Press a key.** `key` presses a key or combination and requires text. A third keyboard action, `hold_key`, holds a key and requires text and duration. All three keyboard actions are shared with computer use, which offers general desktop control.
6. **Read the results.** `get_page_text` extracts all text content from the page, while `find`, which requires text, searches for it and highlights the matches.

When a step calls for a script, `execute_js` runs JavaScript in the page context, and its required text holds the JS code. The demo's README warns against entering personal credentials or sensitive information, and it notes that some sites may have anti-automation measures.